A first-year associate is asked to write a memo on whether the firm's AI-assisted trial preparation is protected. He finds Anthropic's Help Center guidance on using Claude for legal work, with its discussion of *United States v. Heppner* and *Morgan v. V2X*, and is tempted to copy its conclusions as settled law.

That guidance has stated limits. It describes Anthropic's products and Anthropic's perspective on publicly available legal authorities as of June 2026, and it is not legal advice. Anthropic also notes that this area of law is moving quickly, that none of the decisions discussed are appellate, and that courts in other jurisdictions may see things differently.

The associate can use it to learn how Claude is built and which cases to read, then check for developments after June 2026. Whether a configuration meets the firm's obligations is for its own counsel.